A junior advisor studying a fund has questions that concern no particular client. Anthropic's Claude for Financial Advisors plugin handles these in `ask-caisey.md`, which lists three questions for CAISey, CAIS's assistant, that name no household. The first covers a fund's redemption terms: how often it redeems or repurchases, the notice period, any gate or limit, and the next window with its notice deadline. The second asks which of the advisor's clients hold a fund. The third is an education question, such as "What is an interval fund, and how do its repurchase windows work?" Because these name no household, they carry no identity request, the closing sentence that asks CAISey to name the household it is answering about. Each one opens a thread of its own.